Go code sees `""`, Python sees `None`, Ruby sees `nil`, and Java sees `Optional.empty()` when a `chan_` project has no name to return. Each corresponds to `null`, and it occurs if the project is private, deleted, or unnamed, so those IDs might not be matchable to names. The field in question is `project_name` (Java, PHP: `projectName`; C#, Go: `ProjectName`) from Get Project Usage, used with the beta project reports of Claude Platform's Usage and Cost Analytics API (header `analytics-usage-cost-2026-08-24`).